**Reusing a script from Claude Code**

Mei has a status line script that has served her well in Claude Code. Her game studio now rolls out Claude Desktop on third-party (3P), and she hopes to point `sessionStatusLine` (version 4.4212.0 or later) at the same file to get a line of text above the message box.

The inputs differ. Claude Code's status line always sends `cost`, among many other fields. Claude Desktop sends only these, and leaves out any field with no value:

```json
{"session_id":"local_1f0c2a9e-7b3d-4c58-9a16-5e2d8b40c7f3","model":{"id":"claude-sonnet-5","display_name":"Claude Sonnet 5"},"cost":{"total_cost_usd":1.24}}
```

Mei checks two things: whether the script reads any other fields, and whether it falls back to 0 when `cost` is missing, which it should not do. She also expects the totals to disagree at times, because Claude Desktop's sum can differ from Claude Code's total, for example after `/clear`.